A first-year graduate student has a single-cell RNA dataset from a labmate and wants to train a model on it, but she does not know what state the data must be in first. The scvi-tools skill in Anthropic's Bio-Research plugin, kept in the GitHub repository anthropics/knowledge-work-plugins, includes a data preparation reference for this. It covers how to prepare AnnData objects (the `adata` containers that hold the expression matrix with cell and gene metadata) for scvi-tools models, and it calls proper preparation critical.

The reference lists three key requirements. The data must be raw counts, not normalized values. Highly variable genes must be selected. Finally, the data must be registered with a proper `setup_anndata()` call, which in its basic form looks like this:

```python
import scvi

scvi.model.SCVI.setup_anndata(
    adata,
    layer="counts"  # Specify layer with raw counts
)
```